For a grant application, Dr. Osei has to show how strongly several molecules act on one protein. He needs numbers, a description of each experiment, and papers to cite, and he has been reading journal tables by hand.

Claude can fetch these through the ChEMBL connector's `get_bioactivity` tool. It retrieves quantitative activity measurements for compound-target interactions from the ChEMBL database, namely IC50, EC50, Ki, and Kd values, which are measures of potency and binding strength. Alongside the values come assay descriptions, pChEMBL scores (ChEMBL's own activity scores), confidence ratings, and literature references from peer-reviewed journals. Once ChEMBL is connected in Claude, Dr. Osei can write a prompt such as "What compounds have been tested against the BCL2 protein? Show me the most potent ones with their bioactivity data."